**Q: I'm a 2L and fairly picky about how I get taught and how my outlines look. Which knobs does the law-student plugin's profile give me for that?**

Look at two groups of the study profile that `/law-student:customize` shows in the law-student plugin of Anthropic's claude-for-legal repository. Learning style covers Socratic versus summary teaching, how much pushback you want, and whether the plugin rewrites your work or only critiques it structurally. On that last item, the skill warns that the plugin will not write your work for you. Outline preferences covers the outline format (IRAC, CREAC or case-briefing style), the level of rule detail, whether policy discussion is included, and your saved outline templates.